Before rolling Claude out to a data science channel, an admin starts typing a list of package download hosts. She expects to allow each by hand so that Claude can install libraries for its analyses.

That work is usually unnecessary in Claude Tag. Each channel has an environment, the compute configuration its sessions run in. The environment carries its own network access setting, which starts at the **Limited access** level and covers common package registries. Requests to hosts the environment allows pass with no credential.

In an Anthropic-hosted environment, common registries are usually already reachable through that default, without a domain entry (a hostname allowed through a bundle). She can let Claude attempt the install first. If Agent Proxy blocks a host because nothing allows it, Claude names the host in the thread, and she can add it then.